Suppose a slow tool is still working when Claude ends its turn in the Messages API. With async tools this can happen: the application answered the call with `status: "running"`, and Claude concluded its turn without the final output. The stop reason in that case is the ordinary `end_turn`, the same value that signals natural completion. Seeing it doesn't prove that every tool call has completed, so deliver the outstanding result as soon as the tool produces it.